**A task budget read as a ledger of debits**

On the Claude API, a task budget (beta, header `task-budgets-2026-03-13`, on models such as `claude-opus-5-6`) is an advisory token allowance for one agentic turn, meaning everything Claude does in response to one user message that carries no tool results. It helps to picture the budget as an account with an opening balance, where only two kinds of entry are ever debited: tokens Claude generates (thinking, tool calls, text) and content Claude has not seen before.

Anthropic's illustration opens the account with `task_budget: {type: "tokens", total: 100000}`, gives Claude a single `bash` tool, and asks for a security audit of a repository.

| Request | Debit | Kind | Balance when the request ends |
| --- | --- | --- | --- |
| 1 | 5,000: thinking and a `tool_use` block | generated | about 95,000 |
| 2 | 2,800: `npm audit` output | new content | |
| 2 | 4,000: thinking and a second tool call | generated | about 88,200 |
| 3 | 1,200: grep output | new content | |
| 3 | 6,000: findings report | generated | about 81,000 |

Per request, the debits add up to 5,000, 6,800 and 7,200 tokens. Two of the five entries were not written by Claude at all. The client ran the commands and supplied their output, and the budget still paid for both results because each was new to Claude.

All three requests draw on the same account. Request 1 stops with `stop_reason: "tool_use"`, the client executes the tool and resends the history with a `tool_result` appended, and request 3 closes the turn with `stop_reason: "end_turn"`. The balance column is visible only to the model, since the response `usage` object has no remaining-budget field.